"Bug in the agent's plan" is the label a tabletop-miniatures shop attaches to every product-description job that ends with `program_error`. Some of those jobs had perfectly sound plans.

In Claude Managed Agents, dynamic workflows (beta) let an agent write a workflow, a program that runs many agents, and a workflow run can end with `program_error` by two routes. In the first, the server finds after the start that the workflow breaks a rule other than a limit, and a `workflow_run.error` event comes before the ending. In the second, a thread fails after a rate-limited or overloaded model request, with `retry_status.type` set to `exhausted`, and the workflow lets that failure end the run.

For the second route, `program_error` doesn't name the cause. The developer has to read the failed threads' events, looking for a `session.error` typed `model_rate_limited_error` or `model_overloaded_error`.